`response_requested` and `question` are two values of `kind.type` in a Safety Notice, a message from Anthropic in Enterprise Frontier Safeguards (beta), and each is answered through a different channel. A `response_requested` notice is answered by writing the response file for the Safety Case, the file that reports what your team found after investigating. A `question` notice is answered by contacting your Anthropic account team.